A backend engineer named Tomás launched Claude Code with `--permission-mode plan`, asked for a helper to redesign a billing job, and was surprised when the helper began implementing without anyone reading its plan.

This is expected in Claude Code's agent teams, the experimental feature enabled with `CLAUDE_CODE_EXPERIMENTAL_AGENT_TEAMS=1`, where a lead session directs teammate sessions. A teammate spawned in plan mode sends the lead a plan approval request once planning is done. If you haven't changed that teammate's permission mode since it was spawned, Claude Code approves the request the moment it arrives, and the lead never reviews it.

After approval, the teammate leaves plan mode and starts implementing. Claude Code gives it the lead's current permission mode. When the lead is itself still in plan mode, the teammate gets Manual instead.